Sofia's company runs its agents through Claude Platform on AWS. She must replace the GitHub credential on a session's repository, and the snippet she was given uses an Anthropic API key against `api.anthropic.com`.

On AWS, the beta Managed Agents endpoint Update Session Resource has a regional host and uses SigV4 request signing with AWS credentials:

```bash
curl https://aws-external-anthropic.$AWS_REGION.api.aws/v1/sessions/$SESSION_ID/resources/$RESOURCE_ID \
    -H 'Content-Type: application/json' \
    -H 'anthropic-version: 2026-10-21' \
    -H 'anthropic-beta: managed-agents-2026-04-01' \
    --aws-sigv4 "aws:amz:$AWS_REGION:aws-external-anthropic" \
    --user "$AWS_ACCESS_KEY_ID:$AWS_SECRET_ACCESS_KEY" \
    -H "x-amz-security-token: $AWS_SESSION_TOKEN" \
    -H "anthropic-workspace-id: $ANTHROPIC_AWS_WORKSPACE_ID" \
    -d '{
          "authorization_token": "ghp_exampletoken"
        }'
```

The region appears in both the host and the signing scope. `--user` supplies the access key pair, the session token travels in `x-amz-security-token`, and the workspace is named in the `anthropic-workspace-id` header. Rotation currently works only for `github_repository` resources.